**Troubleshooting the MongoDB Atlas notebook for Claude Managed Agents**

These entries cover the Claude Cookbook's Python notebook that builds a fraud-review agent on Claude Managed Agents (Anthropic's hosted agent loop and sandbox) with MongoDB Atlas as its data store.

**Imports of `mongodb_on_cma` or `utilities` fail although the install cell succeeded.** The cell below brings in PyPI packages and nothing else:

```python
%pip install -q "anthropic>=2.0.0" pymongo python-dotenv cryptography pyjwt
```

It supplies the Anthropic SDK (which reaches Managed Agents via `client.beta.*`), `pymongo` for the host-side data path, `python-dotenv`, and the two libraries that sign and verify AP2 mandates, `cryptography` and `pyjwt`. The `mongodb_on_cma/` package and `utilities.py` sit beside the notebook in the repo, so run it from a clone.

**The first check stops with "Set these in your environment / .env".** The message comes from these lines:

```python
dotenv.load_dotenv()
missing = missing_required_env()
assert not missing, f"Set these in your environment / .env: {missing}"
```

Complete the setup from the repo root with `uv sync --all-extras` and `cp .env.example .env`. Then put `MONGO_URI`, the Atlas SRV connection string, in `.env`, along with Anthropic auth if you have not configured it already.

**Hybrid search does not run.** Check the server version. The hybrid pattern fuses vector and full-text results with the native `$rankFusion` stage, which requires MongoDB 8.0+. The recipe, published in June 2026, reported that all current Atlas clusters met this, the free M0 tier among them.

**No embeddings key is available.** This is not a blocker. The seed data ships with precomputed embeddings, so the notebook runs with neither `MDB_ATLAS_API_KEY` nor `VOYAGE_API_KEY`. One of them is needed only for live embedding and reranking.